An ecologist named Hana once got a confident-sounding analysis from an AI tool and had no way to tell how it had been reached. She redid the whole thing by hand and has avoided AI since.

The Claude Academy course AI Fluency for Scientists (beta), built for working scientists in the life sciences, addresses her problem in one of its three stated outcomes. By the end of the course, a learner can:

- ask for answers that can be checked, with the code, assumptions and sources shown
- get help analyzing sensitive data without sharing the data
- hand off a whole workflow, and test whether the result can be trusted

The first skill is the one Hana lacked. She practices these skills in lessons of 2 to 7 minutes, most of them hands-on exercises in Claude.